Marathon organizers send timing exports in assorted formats, and a race-results site wants an agent to load each one into a database, rank the finishers, and draw a chart. The developer dreads maintaining a machine image for this and wiping it between races.

A cloud environment in Claude Managed Agents (beta) removes both chores. Each session receives a fresh, isolated Linux container of its own on Anthropic-managed infrastructure. Common languages, databases, and utilities are installed before the agent starts, so one race's session begins clean and separate from another's.

Two settings remain with the developer. She chooses the network rules for the environment, and she chooses any extra packages to install, such as a charting library the ranking job needs beyond what the container already has.